How soon can file retention go back to its former value after upgrading self-hosted Claude Managed Agents on Kubernetes from 0.17.0 or earlier? Check first whether you've paused an agent. If so, wait until the sessions belonging to that agent have run once more. During that whole period the setting you zeroed before the upgrade, `dispatcher.retentionDays`, stays at `0`. It was zeroed because 0.17.0 and earlier can otherwise remove files that a session hasn't finished with.